The Code with Claude session on Claude on AWS is described as a 45-minute session in which attendees do three things. They stand up Claude Code in Amazon Bedrock, they teach Claude Code their team's conventions with CLAUDE.md, and they turn their everyday workflows into reusable agent skills. The description frames these as work the attendees carry out during the 45 minutes.